**Two engineers talk through a report that keeps getting cut off**

*Ines:* Our annual report generator on the Claude API runs `claude-opus-5-6`, and the text ends halfway through a sentence. Do we have to ask for the whole report again?

*Marek:* Resumable Messages exist for that. One assistant turn can span several requests. The long response pauses, the API gives you a resumption token, and a later request with the token lets Claude carry on from the stopping point. The work isn't restarted.

*Ines:* Is output length the only reason to use it?

*Marek:* There are three. A turn needs more output than a single request allows, a turn needs more time than a single request allows, or long responses get cut off inside a sentence or inside a tool call.

*Ines:* After resuming, do I join the two halves of the broken text block?

*Marek:* The interrupted block arrives whole, with the earlier output and the new output together. The assistant turn is the set of complete blocks from all the responses, and a `stop_reason` of `end_turn` says it's finished.

*Ines:* And if the second request also runs out?

*Marek:* It can pause too. Output that is large compared to `max_tokens` or the server timeout can take several resuming requests. Each round, you add the new complete blocks and send the new token.

*Ines:* Is it generally available?

*Marek:* It's in beta, with the `anthropic-beta` header value `resumption-2026-10-08`. It comes under our agreement with Anthropic, such as the Commercial Terms of Service, plus the Beta Services section of the Service Specific Terms.